At startup, a digital-signage service for a bakery chain asks Claude for the day's greeting, and only afterwards loads the file that sets up its observability. The Ruby developer wants that very first request traced along with the later ones.

The order has to be reversed. For OpenTelemetry tracing with the Anthropic Ruby SDK, the tracer provider (the object configured in `OpenTelemetry::SDK.configure`) must be registered before the first call that should be traced.

```ruby
require "anthropic"
require "opentelemetry/sdk"

OpenTelemetry::SDK.configure do |config|
  config.add_span_processor(
    OpenTelemetry::SDK::Trace::Export::SimpleSpanProcessor.new(
      OpenTelemetry::SDK::Trace::Export::ConsoleSpanExporter.new
    )
  )
end

client = Anthropic::Client.new
message = client.messages.create(
  model: "claude-opus-5-6",
  max_tokens: 1024,
  messages: [{role: "user", content: "Write a short morning greeting."}]
)
```

With the `configure` block moved ahead of the greeting request, registration is done by the time `client.messages.create` runs. This version prints each span to the console.